After several rounds of prompt edits, the team behind a Claude-powered travel itinerary planner sees its score on held-out cases creep up slightly. The lead wants to ship and call it a win, but the error ranges before and after overlap.

Eval hill-climbing (`/claude-api hillclimb`, the loop of running a fixed eval, changing the code and rerunning) has a clear rule for this. The test delta, meaning the change in held-out score from baseline to the winning round, counts as within noise of zero when the confidence intervals overlap or when a paired test over cases isn't significant. In that case the final report says so plainly and recommends not merging. It can then list what would be tried with more budget. An honest statement that the work didn't move the needle serves the team better than a marginal gain dressed up as progress.